The project plan at a book publisher budgets three weeks of preparation before its records pipeline can collect agent conversations: one to obtain access, one to change admin settings, one to upgrade the desktop apps. The pipeline already fetches Claude chats, files, and projects each night through the Compliance API.

All three weeks can be struck. In a Claude Enterprise organization, the Compliance API session endpoints use the same Compliance Access Key and the same `read:compliance_user_data` scope as the chat, file, and project endpoints. They need no new key, scope, setting, or client update, and listing sessions organization-wide has no prerequisite.

The developer points the existing key at `/v1/compliance/apps/sessions/local` and `/v1/compliance/apps/sessions/remote`. Only filtering the remote list to specific users adds a step, which is fetching user IDs from List organization users.